**Caching the stable part of a custom system prompt in Claude Code**

An automation engineer, Wei, runs Claude Code on Bedrock with a custom system prompt: a long block of fixed house rules followed by a few details that change per job. She wants the fixed block treated separately for prompt caching.

The `--system-prompt` flag recognizes a marker line, `__SYSTEM_PROMPT_DYNAMIC_BOUNDARY__`. Claude Code 2.1.334 (December 1, 2026) changed its handling so that the text above the line gets its own cache breakpoint, a marked position in the prompt for caching. The change covers Bedrock, Agent Platform, Foundry, gateways, and setups with experimental betas off.

Wei puts the stable rules above the marker and the per-job text below it:

```
claude -p --system-prompt "Follow the house style rules for all edits.
__SYSTEM_PROMPT_DYNAMIC_BOUNDARY__
This job concerns the search service." "Summarize the open TODOs"
```